**Drawing a network diagram for our MCP tunnel: how many legs are there?**

I'm new to Claude Enterprise and was asked to sketch how a tool call reaches our internal MCP server. Is it one pipe?

**Answer:** Draw three legs. First, tool arguments and results move between the member's app and Anthropic through Anthropic's content delivery network (CDN), like any other Claude request or response. Second, the request goes from Anthropic across the CDN and arrives at your proxy through the tunnel client's connection. Third, your proxy decrypts the request and forwards it along a route to the MCP server; with an `http://` route, that leg is unencrypted. The MCP tunnel protects the traffic between Anthropic and the tunnel stack in your network.